A customer-support bot for an internet provider adds a one-reply note on many turns, such as the current queue length. Chats run long, and the developer worries that dozens of stale notes will add to the bill and confuse later answers.

Turn-scoped system messages in the Messages API avoid both problems. A `role: "system"` message with `clear_at: "next_user_message"` becomes cleared once a user message comes after it. A cleared message keeps its place in the `messages` array, but the model receives none of its text and it costs no input tokens. That holds on the request introducing the later user message and on all subsequent requests.

The bot resends old notes unchanged instead of pruning them. This beta feature needs the `mid-conversation-system-clear-at-2026-08-21` header and works on the models and platforms that support mid-conversation system messages.